**Q: My connector is declared in `.mcp.json`, so the corporate-legal plugin's setup interview should give it a ✓ in the integrations table, shouldn't it?**

A declaration is not enough. The cold-start-interview skill in Anthropic's claude-for-legal repository tells Claude to report ✓ only if an MCP tool call actually succeeded while it probed integrations. A connector that is configured but untested is to be marked ⚪, along with a one-line how-to for confirming it. The skill's wording is direct: "Never report ✓ based on `.mcp.json` declarations alone". The reason it gives is that doing so "misleads users into thinking something is wired up when it isn't."